**Structure of the MCP `Icon` object**

In the Model Context Protocol (MCP) specification 2026-07-28, the `icons` property holds an array of `Icon` objects. Only one field of an `Icon` is required: `src`, a URI pointing to the icon resource. Three fields are optional. `mimeType` states the MIME type when the server's type is missing or generic, `sizes` is an array of size specifications, and `theme` is `light` or `dark`, the preference for the icon background.